No proxy server to run and no API key to ship: a team that wants both for a Mac or iPhone app calling Claude directly from the device should use App Attest. The charges for the app's usage go to the team's own workspace. One condition concerns the destination, because App Attest authentication is offered only for apps whose requests are addressed to `api.anthropic.com`, the Claude API. The route into it is the Swift package Claude for Foundation Models, a beta that needs the OS 27 betas and whose APIs might change.